**Waiting: which plugins it can affect**

Waiting is the state of a Claude Enterprise plugin version that has been stored while the served version, the one members get, stays as it was pending a content scan. It can occur on three kinds of plugin. An unpinned organization-owned plugin can hold a version saved in claude.ai or stored by a Git synchronization. A pinned plugin can hold a version saved in claude.ai. A member-owned plugin can hold a version from either a claude.ai save or a Git synchronization.